Tearing everything down and creating a second tunnel seemed like the only way forward to a developer at a furniture workshop. His test greeting had succeeded, and he now wanted Claude to query the shop's own lumber-inventory MCP server.

The stack from the MCP tunnels quickstart (Claude Platform, research preview) accepts another server in three moves. First, he adds the server to `docker-compose.yaml`, or simply runs it on the same Docker network. Second, he gives it a route, meaning a subdomain paired with an upstream URL, in `config/mcp-proxy.yaml`. Supposing his container is named `lumber-mcp` and listens on port 9000:

```yaml
routes:
  echo: http://hello-mcp:9000
  lumber: http://lumber-mcp:9000
```

Third, he restarts the proxy, the container that reads this config:

```bash
docker compose restart mcp-proxy
```

The subdomain `lumber` is what he then enters in **Subdomain** when adding the tunnel to an agent in the Claude Console.